**Using a cheaper model without breaking the prompt cache**

When part of an agent's work calls for a cheaper model, Anthropic's advice is to hand that work to a subagent and keep the session on its current model. Prompt caches are specific to one model, and swapping models partway through a session breaks the cache. Anthropic's April 2, 2026 article on agent harness design, the practice of deciding what scaffolding belongs around Claude, lists this principle as "Don't change models."